**Checking that your server's auth flow works with Claude**

After building authentication for a remote MCP server that people will use in Claude, a developer needs a way to run through the auth flow with Claude itself. The method is to add the server to Claude by its URL and exercise the flow from there. Adding a server by URL creates a custom connector, so testing a connector means adding your own server as a custom connector.